**`oidc.google_groups` and Google Workspace sign-in for a Claude apps gateway**

`oidc.google_groups` is the Claude apps gateway setting to configure when you want group-based `allowed_groups` or `managed.policies` with Google Workspace. It is needed because Google's id_token doesn't carry groups. Google Workspace sign-in for Claude Code developers itself uses `oidc.issuer` set to `https://accounts.google.com`. If you leave `oidc.google_groups` unconfigured, use `oidc.allowed_email_domains` for membership gating and `managed.policies.match.email_domain` for policy assignment.